A time-based loop is the Claude Code loop type in which you hand off the trigger, according to the summary in "Loop engineering: Getting started with loops" (June 30, 2026). It suits work that happens outside your project on a schedule. The tools to reach for are `/loop` and `/schedule`. An example with `/loop`:

```
/loop 5m check my PR, address review comments, and fix failing CI
```